While debugging a travel-booking assistant, a developer types an `ant` command to list his agents, asking for three results with two fields each. A browsable screen opens, and neither the cap nor the field selection has any effect.

This is how the Anthropic CLI behaves at a terminal when no `--format` is given. List and retrieve commands open `explore`, an interactive TUI (a text interface in the terminal). Before `ant` 2.17.0, `stream` commands did the same. On lists and streams, `explore` ignores `--transform`, `-r` and `--max-items`, which explains the symptom.

On a list, passing `--format json` avoids it:

```sh
ant beta:agents list --max-items 3 --transform '{id,name}' --format json
```

Now `--max-items` caps the total at three, and the `--transform` GJSON path selects `id` and `name` from each agent. Agents are a beta resource, reached through `beta:`.